Nobody at a subtitle-translation company has settled where Claude will run next year. The developer's service sends one Messages API request per scene, and she hesitates to replace her spreadsheet of response times with something that a move might make useless.

OpenTelemetry tracing is safe to plan around here. It is a vendor-neutral standard that records a request as a trace, with a span for each step, and those traces help track latency and token spend.

The Messages API is the one API with OpenTelemetry status "Available" on all seven platforms: the Claude API, Claude Platform on AWS, Claude Models on Google Cloud (Anthropic managed), Amazon Bedrock, Amazon Bedrock (bedrock-runtime), Claude Models on Google Cloud (Google managed), and Microsoft Foundry. All models are covered on each. Managed Agents has narrower reach, being listed on only the first three of those platforms.